**Q: I keep my Rust toolchains on a second drive, outside my user folder. Inside srt on Windows, `cargo` finds no toolchain. Why?**

Without `RUSTUP_HOME`, rustup's shims find no toolchain, and in your setup the Anthropic Sandbox Runtime (Windows alpha) doesn't offer it. Its `windowsProfileReadEnv` function returns variables that point sandboxed tools at your profile. `RUSTUP_HOME` and `CARGO_HOME` are the two that name directories: your own setting if you have one, else `%USERPROFILE%\.rustup` and `%USERPROFILE%\.cargo`.

Each is returned only when the directory exists and the profile read grant reaches it. A location outside your profile is not offered, and the default is not offered in its place.